**Slightly panicking here. We changed our logo, the Sign in with Claude app went back to review, and our original redirect URI is on a third-party domain we can't prove. Do I need to fix that now?**

You don't. Redirect URIs that are already registered on a Sign in with Claude app need no domain proof, and a running review doesn't alter that.

During a review, the proof requirement applies to two things when you edit redirect URIs. The homepage must be on a proven domain for any such change, and each URI that you add must be on a proven domain unless it's local (`localhost`, `127.0.0.1`, or `[::1]`). A proven domain is one you've verified by DNS record. Sign in with Claude is still in beta.